An IT administrator at a design agency has set strict rules on which commands Claude may run in Claude Code, and has the sandbox turned on. She concludes that staff can try any add-on safely, because those controls will catch bad behavior.

Those controls have a narrower scope. Claude Code's permission rules and sandbox cover the tool calls Claude makes. They don't cover the code a plugin runs by itself. Claude Code runs these parts of a plugin outside the sandbox:

- hooks, the shell commands that run at lifecycle points such as before or after a tool call
- monitors, the background shell commands Claude Code starts on its own
- MCP servers and LSP (language) servers
- the processes started by a mod, which is JavaScript running inside Claude Code

Command hooks and monitors run with the user's full permissions. She still needs each plugin reviewed before anyone installs it.